**Spotting a purchase you don't recognize**

If an unfamiliar purchase shows up while Stripe's wallet is connected to Claude Duet, deny whatever approval requests are still waiting. Cut the connection too: select your Claude Duet avatar, select payments, choose Link, and select "Disconnect." Then report the matter without delay to Link Support. These steps apply to the Claude Duet research preview, which US users on Pro and Max plans can use with a US payment method.